A support lead asks why Claude uses a certain model in her team's Slack channel when nobody remembers choosing one there. The site reliability engineer who looks into it suspects the value is handed down from a broader level of settings.

He can check with the `anthropic_beta_claude_tag_slack_channel` data source in the Anthropic Terraform provider (public beta), which reads a channel set up for Claude Tag:

```hcl
data "anthropic_beta_claude_tag_slack_channel" "support" {
  id                = var.channel_id
  include_inherited = true
}
```

With `include_inherited = true`, `settings` holds what applies in the channel once the settings levels above it are taken into account, and every member of `sources` names the level that a value comes from. So `sources.model` points to the origin of the model. When `include_inherited` is `false` or left out, `settings` holds only what the channel itself stores.